Additional Include Directories, found in Visual Studio under C/C++ → General, holds three entries in the project configuration that the Zoom plugin's Build Errors Guide gives for the Zoom Video SDK for Windows. Two point to SDK header folders under the solution directory, and the third points to the jsoncpp headers installed through vcpkg:

```
$(SolutionDir)SDK\h
$(SolutionDir)SDK\h\helpers
C:\vcpkg\packages\jsoncpp_x64-windows\include
```